**Q: For a sales tear sheet, I figure I can reword the disclaimer and drop it in once as the last paragraph. Does the S&P Global skill allow that?**

No. The `tear-sheet` skill in the S&P Global plugin (anthropics/financial-services) requires the attribution and disclaimer in the actual document footer, on every page of every tear sheet, not as inline body text. The footer is exactly two centered lines in 7pt italic, color #666666:

- "Data: S&P Capital IQ via Kensho | Analysis: AI-generated | [Month Day, Year]"
- "For informational purposes only. Not investment advice."

The text must be identical across all tear sheet types for the same company, so it cannot vary by audience. A firm may update the disclaimer text when customizing the skill's Style Configuration for its brand.